**Our security people put a forward proxy in front of all outbound traffic. Is that something I can configure on the Claude Enterprise MCP tunnel stack, or is the stack fixed as shipped?**

You can configure it. An MCP tunnel in Claude Enterprise runs as a stack of components in your network, and that stack's configuration includes proxy settings and chart values. On Kubernetes you deploy the stack with Helm, and a Docker Compose setup exists for a Linux host.

Two different things are called a proxy here. `mcp-proxy` is the stack's own proxy, which connects to your MCP servers as configured in your routes. A forward proxy belongs to your network, and only the stack's connections to Anthropic go through it. Ask your network team to set no time or size limit on the `tunnel-client` connections, since closing one ends the calls it carries.